**Quoted context in the advisor tool**

In the advisor tool (Claude API, beta), the advisor model is handed the transcript of the executor, the model doing the task, as quoted context. The transcript includes:

- your system prompt
- the tool definitions
- earlier turns and tool results
- the text the executor has written so far in the current turn

The executor's thinking blocks cannot be counted on to be visible. A plan that appears nowhere except in thinking might not reach the advisor.